Nomvula maintains a Python backend for a remote cooking-class platform. She needs a helper that issues entry tokens for video sessions. Some callers will supply a session key or a user identity, and others will supply neither.

The Python example in the Session Join Pattern guide, part of the partner-built Zoom plugin in Anthropic's knowledge-work-plugins repository, handles both cases when it builds a Zoom Video SDK JWT, the signed token for joining a session. Its signature is:

```python
def generate_video_sdk_jwt(sdk_key, sdk_secret, session_name, role_type=1, session_key="", user_identity=""):
```

After it assembles the main payload, the function adds the optional claims and signs the token:

```python
if session_key:
    payload["session_key"] = session_key
if user_identity:
    payload["user_identity"] = user_identity

token = jwt.encode(payload, sdk_secret, algorithm="HS256")
return token
```

Both `session_key` and `user_identity` default to empty strings and enter the payload only when they are non-empty. Signing uses the SDK secret with the `HS256` algorithm.